A library catalogue cleanup agent has a quick setting and a painstaking setting. Its developer expects to find a request parameter that switches between them.

On the Claude API, an orchestration mode is no parameter. Anthropic's Python example for `claude-opus-5-6` sends the same request settings in both states and varies only the mid-conversation system messages inside `messages` (supported models and platforms only):

```python
with client.messages.stream(
    model=self.model,
    max_tokens=64000,
    system=SYSTEM_PROMPT,  # static for the whole session
    output_config={"effort": EFFORT},
    tools=[WORKFLOW_TOOL, BASH_TOOL],
    messages=self.messages,
    timeout=REQUEST_TIMEOUT_SECONDS,
) as stream:
    response = stream.get_final_message()
```

`EFFORT` is `"xhigh"`, set at the top level of the request with no beta header, and `REQUEST_TIMEOUT_SECONDS` is 600. The delegating Workflow tool remains available when the mode is off and goes back to per-request opt-in. Fan-out multiplies token usage, and the bash tool runs commands with no sandbox.